**Q: Which Bash permission changes in Claude Code 2.1.347 could break my automation? I have allow rules, and we also run a GitHub Action.**

Two changes to Bash permissions were marked breaking.

The first concerns `xargs`. Allow rules such as `Bash(rm *)` and `Bash(sed *)` no longer cover those commands when `xargs` runs them. Such commands ask for permission, or are refused in `claude -p`.

The second applies to Agent SDK apps and Claude Code GitHub Actions. There, read-only Bash commands that contain shell syntax, such as `$` or brackets, need either the app's permission or a `Bash` allow rule. For your GitHub Action, look for read-only commands with that kind of syntax and make sure one of the two covers them.